`seedance-2.0-r2v`, Seedance 2.0's reference-to-video model, is the default video model in the `quickdesign` skill for any UGC, talking-avatar, promo, explainer or multi-scene work, whatever the duration or segment count. The skill's reasoning is that R2V handles 4-15s single shots just as well as multi-segment work, and it preserves `@Image1` reference labels, multiple `--reference-image` flags and `--reference-audio` voice continuity. Claude is told to switch off R2V only on explicit user opt-in, such as "use Sora 2", or if R2V is unavailable in the registry.